`cp -r` does the copying when you convert a project's `.claude/` setup into a Claude Code plugin. Run from the project root, one command per configuration directory places it at the plugin root, the plugin's own top-level folder:

```bash
cp -r .claude/commands my-plugin/
cp -r .claude/agents my-plugin/
cp -r .claude/skills my-plugin/
```

Leave out the line for any directory your project lacks. Afterwards, `ls -a my-plugin` lets you confirm that every copied directory appears next to `.claude-plugin`.